**Execute-then-revise for Agent Skills**

Execute-then-revise is the loop of running an Agent Skill on real tasks and then rewriting it based on the results. Even a single pass through this loop noticeably improves the quality of the skill. Skills that cover complex domains often benefit from going through it several times rather than stopping after the first round.